A portfolio analyst needs to tell a couple whether their private holdings have grown beyond, or fallen short of, the share they agreed to hold.

In Anthropic's Claude for Financial Advisors plugin, the alts-brief skill answers with its alts % vs. target flag. The flag measures alternatives as a share of household AUM (assets under management) against the IPS (investment policy statement) target and marks meaningful drift in either direction, over or under. Claude is told to prefer an allocation percentage the platform reports over one it computes, since an alts value and a liquid balance may be valued as of different dates. It also notes where the target came from, because a target read from the system of record carries different weight than one the advisor supplied from memory.